**We're putting a proxy in front of Microsoft Foundry for Claude Desktop on 3P. I assume I can delete the resource name from the config now, since the proxy URL replaces it?**

No, keep it. In Claude Desktop on 3P, `inferenceFoundryResource` holds the Microsoft Foundry resource name that the app uses to construct the endpoint URL, and it is still required when you set `inferenceFoundryBaseUrl` to a gateway or proxy. In that case, it should name the resource that sits behind the gateway.

The key is a string and has been available since version 1.2581.0. In the in-app configuration window, it appears as **Azure AI Foundry resource name**. A value delivered by a bootstrap server may need the user's approval before it applies.